Sofia's Model Context Protocol (MCP) server has just run a shipment-tracking tool at the model's request. Until now she pasted the output into an ordinary text message, which left nothing linking the answer to the call.

For sampling, where a server requests model output through `sampling/createMessage`, proposal SEP-1577 (created 2025-09-30) defined a dedicated content type, carried in user messages:

```typescript
interface ToolResultContent {
  _meta?: { [key: string]: unknown };
  type: "tool_result";
  toolUseId: string;
  content: ContentBlock[];
  structuredContent: object;
  isError?: boolean;
}
```

She sets `toolUseId` to the `id` of the model's `tool_use` block, puts the output in the `content` array, and supplies `structuredContent`, which this definition does not mark optional. Only `_meta` and `isError` are optional. The message holding tool results MUST NOT contain other content types. SEP-1577 is a Final, historical record; the current specification is authoritative.